**Q: Writing the IAM-style permissions plan for our own storage under EFS. Write-only access for Anthropic should do, yes?**

Write-only doesn't match how the bucket is used. Enterprise Frontier Safeguards (EFS) on Claude Platform lets your organization bring its own storage and do its own safety review, but automated safety monitoring keeps running, and it depends on traffic in both directions. Anthropic's systems write your Sealed Safety Data into the customer-owned bucket, then read it back to run that monitoring, which checks prompts and responses for misuse.

The check is fully automated, so no person sees your content at that step. What moves to your side under EFS is the storage and the human part of the review.